**Q: Are prompt caching, structured outputs, and batches part of Managed Agents? I can't tell which Anthropic product to look under.**

Look under the Messages API. It is the primary surface for all three, and also for single requests, streaming chat, tool use, and custom agent loops.

The `claude-api` skill, an open-source Agent Skill that gives Claude current reference material, documents two Anthropic surfaces, and the Messages API is the primary one. The other is Claude Managed Agents (beta), an Anthropic-hosted surface for server-managed stateful agents. If your task is batch processing, caching a prompt, or getting structured output, start from the Messages API material.